Needs approval is the setting that the 11 limited Outlook, Calendar, and Teams write tools in Claude's Microsoft 365 connector will receive if an admin hasn't set them individually when Anthropic removes the limit on or after December 9, 2026. This holds even when the connector's default restriction is No restriction, but not when the whole connector is Blocked. Saved settings are kept, so a Blocked tool stays Blocked. The change covers Team and Enterprise organizations that added the connector before November 9, 2026, except those that have enabled HIPAA.